**Q: Sync streaming, Anthropic Java SDK. I want to print Claude's text live and keep the complete message. One pass?**

One pass is enough. Insert `Stream.peek()` at the start of the pipeline so that a `MessageAccumulator`, the SDK helper that builds a `Message` from stream events, records each event. The later stages pick out the text deltas, meaning the incremental pieces of text, and print them.

```java
MessageAccumulator messageAccumulator = MessageAccumulator.create();

try (StreamResponse<RawMessageStreamEvent> streamResponse =
         client.messages().createStreaming(createParams)) {
    streamResponse.stream()
        .peek(messageAccumulator::accumulate)
        .flatMap(event -> event.contentBlockDelta().stream())
        .flatMap(deltaEvent -> deltaEvent.delta().text().stream())
        .forEach(textDelta -> IO.print(textDelta.text()));
}

Message message = messageAccumulator.message();
```

`client` is an `AnthropicClient`, `createParams` is a `MessageCreateParams`, and `IO.print` is JDK 25 style.